**`source_type` in `anthropic_rbac_group`**

`source_type` is a read-only string attribute of the `anthropic_rbac_group` data source in the Anthropic Terraform provider (public beta). It tells how an RBAC (role-based access control) Group was created, and it has two available values:

```
"direct"
"scim"
```

The value `"direct"` marks groups that were created directly, for example in the organization's admin settings. The value `"scim"` marks groups that the identity provider provisioned.